**We use in-app Entra ID sign-in with the broker flow, and nobody has enabled browser sign-in for Claude Code. Whose credentials are behind our developers' model requests?**

The developers' own. With in-app Entra ID or in-app Workforce Identity sign-in on a connection whose flow is `broker` (sign-in through the operating system's Microsoft identity broker), and with **Allow Claude Code to sign in with the browser instead of the Entra broker** turned off, Claude Code still uses your organization's connection. The model requests are signed with each developer's own Google Cloud or Azure credentials. A gateway or Amazon Bedrock proxy connection behaves differently: Claude Code can't use it while that switch is off.